**Turning a sentence into an access rule**

The ticket for a chess-commentary bot reads: "Let the `inference-worker` pod in the `inference` namespace of our EKS cluster call the Claude API." The developer needs the configuration that expresses it.

That configuration is a federation rule in Workload Identity Federation (WIF), which exchanges the pod's projected token for an Anthropic token:

```json
{
  "name": "prod-inference",
  "issuer_id": "fdis_...",
  "match": {
    "subject_prefix": "system:serviceaccount:inference:inference-worker",
    "audience": "https://api.anthropic.com"
  },
  "target": { "type": "service_account", "service_account_id": "svac_..." },
  "workspace_id": "wrkspc_...",
  "oauth_scope": "workspace:developer",
  "token_lifetime_seconds": 3600
}
```

`issuer_id` refers to the federation issuer registered for the cluster. In `match`, `subject_prefix` is compared with the Kubernetes `sub` claim, which has the form `system:serviceaccount:<namespace>:<service-account-name>`, and `audience` is the Anthropic audience. `target` names the Anthropic service account. The pod must project a dedicated token with that audience, because the default AWS token (audience `sts.amazonaws.com`) is not meant for this exchange. Enter the values in the Claude Console wizard or send them to the Admin API.